Server-side templates were one of the alternatives that the Model Context Protocol (MCP) proposal SEP-1034, created 2025-07-22, weighed for pre-filling elicitation forms. Elicitation is the MCP mechanism by which tools request information from a user on demand. Under the template approach, each server would have maintained its templates separately. The proposal rejected this because it adds complexity, and instead placed an optional `default` field directly in the elicitation schema, following the precedent of `BooleanSchema`. SEP-1034 is a Final historical record, and the current MCP specification holds the authoritative requirements.